**Worked example: a product card call with an unknown id**

Suppose a shopping agent built on anthropics/commerce-agents calls `present_products` with three ids. Two belong to products that a tool returned earlier in the session, and the third has no provenance, meaning that no tool result from this session contains it.

1. The model's arguments hold its choices: the ids, their order and a reason for each. Under the repository's contract, titles, prices and images are supplied by the server from records that tools returned, so no model-authored value reaches the frontend.
2. The executor validates the call, and `run_presentation` in `commerce_common/presentation.py`, the only runner for presentation tools, enriches it.
3. The component's enrich hook looks the ids up. Shopping components draw on `ShoppingSessionState.seen_products`, the cart, or an order read. The hook drops the third id and appends a note that names it.
4. A `ui` event carries the enriched component with two products to the host. The model never sees that payload; it reads the executor's `displayed_text` and the hook's note.
5. `outcome_events` in `commerce_common/turn.py` puts the call id on the `ui` event as `stream_id` and sends the `tool_result` after it. The `status` of a `tool_result` is `ok`, `error`, or `blocked`.

Had all three ids lacked provenance, nothing would have been left to show, and the hook would have raised `PresentationRefused`. That exception returns as a held call if it names a gate, and as an error if it does not.

A host on one of the Agent SDK runtimes gets the outcome differently: the executor is the same, but the payloads arrive together in `result.ui` once the turn is over.